**Practice problems: find the flaw in the Agent Skill**

Each item shows part of an Agent Skill, the package of `SKILL.md` instructions and bundled files that Claude uses on Claude Platform. Scripts are in Python.

**Problem 1**

```python
def process_file(path):
    return open(path).read()
```

*Answer.* The function fails on any error and defers the cleanup to Claude. Skill scripts should "solve, don't defer." A better version catches `FileNotFoundError`, prints a message, creates the file with default content and returns `""`. It also catches `PermissionError`, prints that the path cannot be accessed and returns a default.

**Problem 2**

```python
TIMEOUT = 47
RETRIES = 5
```

*Answer.* These are "voodoo constants" (Ousterhout's law): magic numbers with no stated reason. An author who does not know the right value cannot expect Claude to work it out. A justified setting looks like `MAX_RETRIES = 3` with a comment that three retries balances reliability versus speed, or `REQUEST_TIMEOUT = 30` with a comment that HTTP requests typically complete within 30 seconds.

**Problem 3**

The instructions say, "You can use pypdf, or pdfplumber, or PyMuPDF, or pdf2image, or..."

*Answer.* The menu is confusing. Unless several approaches are necessary, give a single default plus an escape hatch: pdfplumber for text extraction, and pdf2image with pytesseract instead when a scanned PDF needs OCR.

**Problem 4**

Across many real tasks, Claude keeps rereading one reference file and never opens another.

*Answer.* Consider moving the reread content into `SKILL.md`. The untouched file may be unneeded, or the main instructions may not point to it well enough.